**Q: When a client asks my MCP server for a prompt, does it get back a plain string that it then has to wrap in a message itself?**

No, the server returns a list of messages. A prompt in an MCP (Model Context Protocol) server defines a set of user and assistant messages that clients can use directly. When a client requests the prompt, the server hands back that list, and it can be sent straight to Claude. The list may be short: a document-formatting prompt in a Python MCP server can end with `return [base.UserMessage(prompt)]`, where `prompt` holds the instruction text and `base` comes from `from mcp.server.fastmcp.prompts import base`. That produces a single message with the role "user".